**Ran a `--exec` job before lunch, came back an hour later, and the row is gone. Where's the log file?**

There isn't one. For a Claude Code background shell job, started with `claude --bg --exec` or the `!` prefix in agent view, the captured output stays in memory and isn't written to disk. About five minutes after the command exits, the row and its output clean up automatically, so you need to read the result before then.

While the row still exists, you have three ways to see the output:

- Attach to the row in agent view (`claude agents`, in research preview).
- Press `Space` to peek without attaching.
- Print it from your shell, using the job's ID:

```bash
claude logs <id>
```